**Decision guide: matching a research bottleneck to a Benchling assistant**

Benchling, an R&D platform for biotech, offers AI assistants powered by Claude. This guide pairs common bottlenecks with the assistant that Anthropic's case study on Benchling describes for each.

**If reviews of scientific documentation are slow or mistakes slip through,** the match is Notebook Check. It automates the initial review, identifying errors and missing data before a human reviewer sees the work. Its purpose is better data quality and experiment reproducibility. Over 100 organizations used the feature, the case study reported, to accelerate reviews while catching mistakes that might otherwise go unnoticed.

**If the data is in a database but getting answers takes hours,** SQL Assistant applies. Scientists state what they want in plain English, and it generates database queries and dashboards. Teams with limited technical expertise benefit especially. The reported improvement in answering scientific questions is from hours to seconds.

**If results are scattered across study reports and instrument files,** Data Entry Assistant comes into play. It converts that unstructured material into structured records that can be searched.

**If the question spans several studies,** the format of the data matters. The case study says that once information is automatically organized in standardized formats, researchers can examine relationships that disconnected documents had kept hidden. One example it gives is how drug formulation correlates with effectiveness across multiple studies.